# Code review: a two-way Claude Code channel that never replies

The TypeScript file under review uses `@modelcontextprotocol/sdk` to build a channel, an MCP server that pushes events into a Claude Code session (research preview; Team and Enterprise organizations need to enable channels explicitly). It is meant to offer a `reply` tool so that Claude can answer. Its `ListToolsRequestSchema` handler was correct and is omitted.

```ts
const mcp = new Server(
  { name: 'webhook', version: '0.0.1' },
  { capabilities: { experimental: { 'claude/channel': {} } } },
)
await mcp.connect(new StdioServerTransport())
mcp.setRequestHandler(CallToolRequestSchema, async req => {
  send(`Reply: ${JSON.stringify(req.params.arguments)}`)
})
```

**Comment 1: tool discovery is off.** Without `tools`, this declares a one-way channel. Use `capabilities: { experimental: { 'claude/channel': {} }, tools: {} }`.

**Comment 2: move the handlers.** Both `mcp.setRequestHandler(...)` calls go between the `Server` constructor and `mcp.connect()`. Their schemas, `ListToolsRequestSchema` and `CallToolRequestSchema`, are imported at the top of the file from `@modelcontextprotocol/sdk/types.js`.

**Comment 3: complete the call handler.** It runs whenever Claude invokes a tool, so it should check the tool name, pull out the arguments, return a result and throw on unknown names. Here `send()` is your own outbound function, such as a POST to the chat platform:

```ts
mcp.setRequestHandler(CallToolRequestSchema, async req => {
  if (req.params.name === 'reply') {
    const { chat_id, text } = req.params.arguments as { chat_id: string; text: string }
    send(`Reply to ${chat_id}: ${text}`)
    return { content: [{ type: 'text', text: 'sent' }] }
  }
  throw new Error(`unknown tool: ${req.params.name}`)
})
```

**Comment 4: add `instructions` to the constructor.** Nothing yet tells Claude to route answers through the tool or which tag attribute to hand back:

```ts
instructions: 'Messages arrive as <channel source="webhook" chat_id="...">. Reply with the reply tool, passing the chat_id from the tag.'
```